A systems analyst at a university is documenting an aging scheduling tool that talks to the first version of Zoom's API. She needs a formal description of that older version to understand which calls the tool could be making.

According to the OpenAPI reference in the partner-built Zoom plugin for Claude (anthropics/knowledge-work-plugins), a specification for the legacy Zoom API v1 exists in the github.com/zoom/api-v1 repository. It is a Swagger 2.0 JSON file, it covers about 93 endpoints, and its status is deprecated. The download is named `openapi.v2.json`, the same filename used for the v2 spec, so the repository is what tells the two apart: `zoom/api-v1` holds the v1 description, and `zoom/api` holds the v2 one, which covers about 103 endpoints and is also deprecated.